**Telling three Claude Tag write failures apart**

An environment or self-hosted runner pool that the organization doesn't have produces `404`. An environment that has been archived produces `400`. A third failure concerns timing: if someone makes another change while the request is running, the API can answer with a `409` conflict error, and in the usual case, though not every case, nothing from the request's settings was stored. These responses come from the Claude Tag API, a beta restricted to Claude Enterprise organizations.